**Q: Which errors can `include_inherited` cause in the Claude Tag API, and which are worth retrying?**

There are two. The `include_inherited` query parameter asks for values after inheritance in place of stored ones, and it belongs on `GET` requests.

A `400` means your request needs fixing: the value wasn't a boolean, or you attached the parameter to a setup or an update. Those write responses always contain stored values, so follow the write with a separate `GET` to see what applies.

A `503` is the one to retry. It appears when the parameter is `true` and the API couldn't read one of the inheritance levels, so send the same request again. The Claude Tag API is in beta, for Claude Enterprise organizations only.